**Q: I'm listing what my Claude Managed Agents agent can touch. Is `agent_toolset_20260401` just a shell plus file editing?**

It covers more than that. The prebuilt toolset `agent_toolset_20260401` in Claude Managed Agents, Anthropic's hosted agent service, bundles eight tools. Six of them are the shell and file tools: `bash`, `read`, `write`, `edit`, `glob` and `grep`. The other two reach the web: `web_fetch` and `web_search`.

The web pair matters for your list, because the short form of the toolset switches on all eight:

```yaml
{type: agent_toolset_20260401}
```

An agent configured that way can search the web and read URLs even if you only intended it to work on files. To get the six non-web tools alone, you disable `web_fetch` and `web_search` by name in the toolset's `configs`.